For most of a day, a podcast transcription service's encryption key was unusable. After the repair, the on-call developer waits for the backlog of Anthropic alerts to arrive, and no backlog comes.

None will. The alerts are organization webhooks, a Claude API beta (header `webhooks-2026-10-07`), and this endpoint depends on the customer-managed encryption key of the default workspace. Events that Anthropic can't deliver while the key is unusable are dropped and never sent later. The endpoints stay enabled, and new deliveries resume once Anthropic can use the key.

What remains is to catch up on missed events by checking the resources directly. The developer confirms that each endpoint's `state` is `enabled`, lists the encryption keys and validates each one, and lists customer-owned storage buckets. For buckets covered by Anthropic's daily check, `status.healthy` set to `false` marks one that needs a response.